**Handover note: remaining work after a database restore of self-hosted Claude Managed Agents**

This note is for the operator who takes over once the old release's server is up on the restored database and the restored records are corrected. "Old" means the release the backup came from, and "new" means the release being rolled back. In a restore without a release change, both words refer to the release you run.

**Workers come first.** Any workers that were stopped for the restore are started before the sandboxes.

**Sandbox startup depends on the platform.** A Kubernetes deployment needs one Helm run per environment, issued from the old archive's top directory. Each run uses the release name, namespace, and sandbox values file that belong to that environment, and deploying this chart restarts the dispatcher.

```bash
helm upgrade cma kubernetes/chart --namespace cma -f cma-values.yaml --wait
```

A Docker Compose deployment brings up the remainder of the stack with a single command. It belongs in the first terminal, never in the second one that is set up as a client of the server.

```bash
docker compose up --build -d
```

**Follow-up items after testing the deployment:**

- *Idle cleanup* was turned off before the restore. Check when turning it on again is safe.
- *Scheduled deployments,* if they were paused, are unpaused by their creators. Ask each creator to resume only those still wanted.
- *Files API contents* may be missing. Where the restored deployment uses the Files API, `cma-server files audit` lists the files whose contents are gone. Instructions for running it are in the new archive's documentation.